`anthropic-version` and `x-api-key` are the two headers listed for List project attachments in the Claude Compliance API. Both are strings, and `x-api-key` is the one marked optional. This curl call sets `anthropic-version` to `2026-10-21` and sends the key held in `ANTHROPIC_COMPLIANCE_API_KEY` as a bearer token in the `Authorization` header:

```bash
curl https://api.anthropic.com/v1/compliance/apps/projects/$PROJECT_ID/attachments \
    -H 'anthropic-version: 2026-10-21' \
    -H "Authorization: Bearer $ANTHROPIC_COMPLIANCE_API_KEY"
```